**Q: Same MCP server on the allowlist and the denylist in Claude Code. Which wins?**

The denylist wins. Claude Code has two policy settings for MCP servers: `allowedMcpServers` lists the servers that users can add, and `deniedMcpServers` lists servers to block. A server that matches a `deniedMcpServers` entry stays blocked even when it also matches an `allowedMcpServers` entry. In this configuration, `filesystem` does not load:

```json
{
  "allowedMcpServers": [{ "serverName": "filesystem" }],
  "deniedMcpServers": [{ "serverName": "filesystem" }]
}
```

Adding the server to the allowlist therefore can't undo a denial. The matching deny entry has to go before the server can load.